`CreateVault`, `GetVault`, `ListVaults`, `UpdateVault`, `ArchiveVault` and `DeleteVault` make up the set of vault permissions in AWS IAM for Claude Platform on AWS, all under the `aws-external-anthropic` prefix. `CreateVault` authorizes `POST /v1/vaults`, and `ListVaults` authorizes `GET /v1/vaults`. On the path `/v1/vaults/{id}`, `GetVault` covers GET, `UpdateVault` covers POST and `DeleteVault` covers DELETE. `ArchiveVault` has its own route, `POST /v1/vaults/{id}/archive`.